A release manager at a logistics firm is about to approve a Windows app that embeds Zoom video and wants a short list to walk through with the developers first. The Zoom plugin's Video SDK Windows guide provides an eight-item production checklist meant for use before deploying:

```
[ ] Audio: Set audioOption.connect = false, start in onSessionJoin
[ ] Video: Subscribe only after onUserJoin/onUserVideoStatusChanged
[ ] Memory: Track and cleanup all native handlers
[ ] Threading: Marshal all UI updates to main thread
[ ] Disposal: Implement IDisposable with destructor/finalizer
[ ] Frame Rate: Throttle video at 30fps to prevent UI lock
[ ] Error Handling: Try/catch all SDK calls
[ ] Cleanup: LeaveSession before Cleanup on app close
```

The first two items concern timing: audio starts after the session join callback, and video subscription waits for a user callback. The remaining six cover memory, threading, disposal, frame rate, error handling and shutdown order.